**Turning a remark about Wikipedia into a grading rule**

The owner of a Claude-powered research tool says that its answers shouldn't cite Wikipedia. Copying those words into the eval would fix the rule to one site, although the concern underneath is the credibility of sources. The better line reads "cites credible sources". Once it is added, the remaining lines deserve a look too, in case another one already measures that quality and would count it a second time. Stating the principle and removing such duplication are what make rubric criteria well formed.